A pull request at a warehouse-inventory software company adds a call that creates the Claude Platform workspace for customer traffic. The reviewer sees two storage fields and a key field and wants to know what belongs in each.

When the Admin API creates an Enterprise Frontier Safeguards (EFS) workspace, the request sets these fields:

* `safeguards_storage`: the company's bucket.
* `transcripts_storage`: the same bucket.
* `external_key_id`: only if the company uses a customer-managed key, which is optional.

Two checks matter in review. If the storage fields name different buckets, Safety Cases and Transcripts (readable copies of prompts and responses) might not arrive. Attaching a customer-managed key is also permanent, so the key should be confirmed before the merge. If the request returns `baa_confirmation_required`, the workspace is created in the Claude Console instead.